Viewers of a live cooking stream type questions into chat, and a Claude-powered helper replies. An answer that lands minutes late is useless, yet nobody on the team has set how long the helper waits.

Left alone, the Anthropic Python SDK gives a non-streaming request 10 minutes before it times out. The `timeout` option changes that, and a float is read as seconds. Set on the client, it covers all requests. Passed through `with_options()`, it overrides the limit for one request:

```python
from anthropic import Anthropic

client = Anthropic(timeout=20.0)  # 20 seconds for all requests

client.with_options(timeout=5.0).messages.create(
    max_tokens=1024,
    messages=[{"role": "user", "content": "Hello, Claude"}],
    model="claude-opus-5-6",
)
```

On timeout the SDK raises `APITimeoutError`. Timed-out requests are retried twice by default, so the helper's total wait can exceed the number it sets.